Anthropic's authorization server, `auth.claude.com`, needs evidence that a request really originates from a particular Linked billing (beta) OAuth app. The product's back end supplies that evidence as a JWT with a short lifetime, which it obtains from the developer's own identity provider. On Claude Platform, this token is called a client assertion.